Sofia keeps a pinned chat reminder telling her engineers to make Claude push before they take a break, because commits disappear whenever a session comes back on another machine.

Her Claude Code self-hosted environment (public beta on Team and Enterprise plans) has a runner flag for this. With `--push-outcome-on-release`, a runner makes a best-effort push of the session's outcome branches before releasing it, and the resumed session starts from those commits. Every runner needs the flag, since one without it resumes from the starting branch.

```bash
claude self-hosted-runner \
  --environment-secret-file /etc/claude/environment-secret \
  --base-dir '<writable-dir>' \
  --push-outcome-on-release
```

First, Sofia must restrict who can push to `claude/*` refs on the source remote, because on resume the runner fetches the previously pushed branch without verifying who pushed it. Behind a self-hosted Agent Proxy, she should review its Git and GitHub limits first. Uncommitted changes are still lost.